Hosting the sandbox yourself adds one more thing that a Claude Managed Agents (beta) session can wait for: the result of a tool, which your sandbox has to send back. If you run a self-hosted sandbox and a tool call shows no result yet, check whether your sandbox has returned it. The event that waits in this situation is `agent.tool_use`.